Photos, ratings, reviews, business information and the response times of service professionals are among the details that a Claude user can see in local business results powered by Yelp. They appear when the user searches with the Yelp plugin, whose Claude marketplace listing names these items and adds that results include more. The listing says such a search can cover any local business need.